**We use Claude Platform on AWS, and I can't find an `estrg_` ID for our External Storage bucket. What does the ID look like there?**

Through Claude Platform on AWS, External Storage whose `provider_config.type` is `aws` is identified by its bucket ARN, in this form:

```
arn:<partition>:s3:::<bucket_name>
```

Replace `<bucket_name>` with the name of the bucket, and `<partition>` with the partition that the bucket's region belongs to. That ARN takes the place of the usual ID starting with `estrg_`. It is the value to supply as `external_storage_id` when you call the beta Update External Storage endpoint, `POST /v1/organizations/external_storage/{external_storage_id}`, to rename the storage or clear its name.